human-design is the name of the single skill included in the Human Design plugin, which is listed in the Claude plugin marketplace. The listing says the skill designs and builds interfaces that look made by a person for the product, not generated. It names marketing sites, web apps, desktop and mobile apps, and online stores as what the skill handles, and says that it derives a design identity from the subject.